**Making a workflow available in later chats**

A process explained to Claude in one conversation can be reused in future chats, provided the package Claude built from that explanation gets saved. That package is the skill file, the output of conversational creation in Claude Skills. To review what you currently have, or to add or remove something as your needs change, go to your skills.